An accurate tally of steps that give the user nothing to read depends on being able to tell a `thinking` block with text from an empty one. Claude Fable 5.2 returns its between-tool-call updates as `thinking` blocks, so a harness has to receive their text to recognize that the model reported something. Two `display` values provide it: `"summarized"`, and the beta `"updates"` value that uses the `thinking-display-updates-2026-08-18` header. The value to avoid for this purpose is the default, `"omitted"`, under which all `thinking` blocks arrive blank.